Reading through a week of logs, the operator of an online bike shop's assistant sees the same pattern hundreds of times: a lookup for an order-status function, returning the same function every time.

The assistant uses the client-side tool search pattern for Claude, in which Claude calls a `tool_search` tool and the shop's code returns matching tool definitions, the descriptions Claude needs in order to call a tool. The Claude Cookbook recipe "Tool search with embeddings" (November 24, 2025) lists a fitting next step: cache frequently used tool definitions to reduce repeated searches.

The order-status definition is an obvious candidate for that cache. This suggestion differs from another one in the same recipe, caching embeddings to disk, which is aimed at reducing startup time. The recipe's implementation uses the Anthropic Python SDK with the beta header `advanced-tool-use-2025-11-20`, and the cache is an addition the operator builds.